A developer maintaining a link-preview service plans to move it to a newer version of Claude's page-reading tool and wants to know what else changes besides features.

The web fetch tool retrieves webpages and PDFs. It is available on every model and is eligible for zero data retention (ZDR), though restrictions apply to Covered Models. The version matters here. `web_fetch_20260209` and later versions are not eligible for Legacy ZDR or EFS ZDR by default, because they use dynamic filtering. With dynamic filtering, available with Claude 4.6 and later models and Claude Mythos Preview, Claude writes and runs code to filter fetched content before it reaches the context window.

To turn dynamic filtering off, set `"allowed_callers": ["direct"]` on the tool in the Messages API request:

```json
{
  "type": "web_fetch_20260318",
  "name": "web_fetch",
  "allowed_callers": ["direct"]
}
```

Website publishers might still retain request data, such as fetched URLs, under their own policies.